Sofia runs engineering operations at a startup and has two errands before lunch: get Claude into the team's Slack, and get Claude onto her phone for the train ride home. She already has Claude Code open in a terminal.

Both errands start from that session. The `/install-slack-app` command installs the Claude Slack app. It opens a browser, where she completes the OAuth authorization flow:

```
/install-slack-app
```

For the phone, the `/mobile` command shows a QR code to download the Claude mobile app, which she scans with her camera:

```
/mobile
```

`/mobile` has two aliases, `/ios` and `/android`. They are alternative names for the same command, so Sofia can type whichever one matches the phone in her hand and get the download QR code.